**Q: Migration to Claude Enterprise is done. I assume I can now pull the import key from our Claude Desktop policy and clear out the old cloud provider data?**

Keep both. Leave `importThirdPartyHistoryIntoOrgUUID`, the key holding your organization ID, deployed, and hold on to the data of Claude (third-party), meaning Claude Desktop as it ran on your cloud provider. The **Settings > Privacy > Import** option needs the key and the data, and users rely on it to add items that a migration step left behind. This holds even when the migration status file shows an empty `gaps` list.

The copy goes in one direction only. Work done in Claude Enterprise stays in Claude Enterprise and doesn't appear in Claude (third-party).